Getting creative files into a shared library and Meta ad account is the area covered by six tools in one Claude marketplace plugin. Two carry share links in their names: `create_upload_share_link` and `get_upload_share_link`. Three more are named for uploads: `create_upload_batch`, `complete_upload` and `get_upload_content`. The sixth, `group_aspect_ratio_variants`, is named for aspect ratio versions of a creative. They belong to Lena, made by Extuitive.